**Are there new statuses or events to handle?**

Client code has no additional statuses, stop reasons or event types to recognize, but it will see status changes at different moments. For example, a call can be waiting for your answer while a script is computing, the server is executing another call, or the agent is responding. The thread then stays `running`, and a session with any thread in that status isn't idle. This timing shift is the effect of async tools, a beta feature of Claude Managed Agents.